Last year Ines administered tools for a marketing agency whose code lived on GitLab.com. Now she works for a logistics company that runs GitLab on its own publicly reachable server. A former colleague told her that connecting Claude to GitLab required no hostname at all, and she wants to know whether that applies to her.

The colleague's experience holds for GitLab SaaS. In Claude Tag's **Connect GitLab** form, the **Allowed websites** list on the **Advanced** tab comes with `gitlab.com` preset, so the agency had no host to enter. A self-managed instance, one that a company hosts itself, is not preset. Ines has to open **Advanced** and add her instance's hostname under **Allowed websites** herself.

Her server also has to stay reachable from the public internet. In an Anthropic-hosted environment, a privately networked instance without a public address can't be connected.